An automation rate of 40-50% in customer support can mean little when the automated queries are simple ones that needed minimal time in the first place. Companies were reporting exactly such figures, and three people at Monzo (Dimitri Masin, Neal Lathia and Danai Antoniou) noticed it. They concluded that meaningful operational impact lay in complex, time-consuming queries. Anthropic's case study presents that observation as the opportunity taken up by Gradient Labs.